**Is there a separate error format for off-screen clicks?**

I already report capture failures in my `computer_toolset_20260801` integration on the Claude API. Now I need to cover clicks beyond the edge of the display and actions that crash. Does each need its own error type?

**Answer:** One shape covers all three cases: failed screenshot capture, coordinates outside the display bounds, and actions that fail to run. Return a `tool_result` with `"toolset_name": "computer"` and `is_error: true`, and change only the call ID and the message, which should say what went wrong. An out-of-bounds click could be answered like this, with wording of your choice:

```json
{
  "type": "tool_result",
  "tool_use_id": "toolu_01A09q90qw90lq917835lq9",
  "toolset_name": "computer",
  "content": "Error: Coordinates are outside the display bounds.",
  "is_error": true
}
```